**Worked example: from a Compliance API session list to a transcript**

A reviewer at a Claude Enterprise organization wants the transcript of a recent Cowork session that ran in Claude Desktop. Sessions on users' machines are local sessions, and all three local endpoints need a Compliance Access Key with the `read:compliance_user_data` scope.

The reviewer starts with the list endpoint, using cURL:

```bash
curl -G "https://api.anthropic.com/v1/compliance/apps/sessions/local" \
  -H "x-api-key: $ANTHROPIC_COMPLIANCE_ACCESS_KEY" \
  -H "anthropic-version: 2026-10-21" \
  --data-urlencode "created_at.gte=2026-07-01T00:00:00Z" \
  --data-urlencode "limit=100"
```

The response holds a `next_page` token and a `data` array. One entry reads:

```json
{
  "type": "compliance_local_session",
  "id": "clls_01HxKpLmNoPqRsTuVwXyZaBc",
  "organization_uuid": "9a1e0000-0000-0000-0000-000000000000",
  "workspace_id": "wrkspc_01SvYKoWVRVHoEbwESNvzYdR",
  "user": {
    "id": "user_01GpKpLmNoPqRsTuVwXyZaBc",
    "email_address": "engineer@example.com"
  },
  "product_surface": "cowork",
  "created_at": "2026-07-09T14:02:11Z",
  "updated_at": "2026-07-09T14:02:38Z",
  "tags": {
    "cost_code": "CC-4410"
  }
}
```

That `id` fills the `{session_id}` slot in the other two endpoints. `GET /v1/compliance/apps/sessions/local/{session_id}` returns this session's metadata, and `GET /v1/compliance/apps/sessions/local/{session_id}/messages` returns the conversation itself.

A week later the reviewer wants only those July-onward sessions that have been active recently. Adding `updated_at.gte` to the same list request keeps sessions whose latest inference call, meaning a Claude API call from the client, happened at or after the supplied time. The filter works together with `created_at.gte`, and the sort order and paging stay as they were.

Every one of these calls counts against the shared Compliance API rate limit only, since the extra request budget on remote (cloud) session endpoints does not apply. Two failures are worth handling: a 404 saying `Local sessions are not available.` means the parent organization lacks local sessions, and a 503 means listings or captured content cannot be served for the moment.